Noor's data team wants Claude Code sessions on their self-hosted runners to call a few cloud services without each runner holding its own cloud credentials. She plans to let sessions use the cloud identity of the VM that runs the self-hosted Agent Proxy (public beta).

Two steps come before she allows that. First, she keeps secret stores and other risky hosts out of the entry for that identity in the proxy's secrets file. Second, she turns on blocks on dangerous cloud calls with this environment variable:

```
SELF_HOSTED_AGENT_PROXY_BLOCK_DANGEROUS_CLOUD_CALLS
```

Those blocks are best-effort, so the identity's own rights still have to be limited. It should have only what the proxy needs, and it must give sessions no route to the machines, disks, snapshots, VM images, or secrets of the proxy, other runners, or the orchestrator.